A pipeline that grants Slack teams their tools has to find a set of access, read it, revise it, put it in a channel or workspace, and remove it later. Claude Tag calls that set a Bundle, and the Bundle endpoints handle those steps by listing, getting, updating, attaching and detaching. Organization owners and Claude Tag admins create Bundles in claude.ai and can delete them only there. These endpoints belong to the beta Claude Tag API for Claude Enterprise organizations.